Before a Warsaw law firm adds a new tool to Claude, its IT administrator is asked to write a short note for the partners saying what the tool contains and which address it talks to. The tool is the Lawtern plugin from the Claude marketplace, which covers Polish and EU law.

His note has two parts. First, the plugin includes one connector, named Lawtern, and it connects to `mcp.lawtern.com`. The listing calls it an MCP connector and describes it as the route to Lawtern's legal sources. Second, the plugin comes with a package of law-firm skills, which the listing describes in Polish as "pakiet skilli kancelaryjnych". That package covers research, entity verification, and the analysis and editing of contracts. He adds the listing's warning that answers are informational and do not constitute legal advice.